**We use our parent organization's key for everything in the Compliance API, so I assumed it could read a child organization's attestation comments. Security posture keeps returning `requires_organization_key`. Should I keep retrying?**

No, retrying does not help. In the response of `GET /v1/compliance/organizations/{organization_id}/security_posture`, a `comments_status` of `requires_organization_key` means that the API key was not created in that organization, and a key created for the parent organization is one example. Only a key created in the organization can read its comments, so every `comment` is null for your key.

You still get `attested_by`, the record of who attested, returned as it would be to a key created in the organization.

This status does not say whether the endpoint returns comments for the organization at all, so a key created there is not guaranteed to see them.